Ecommerce KPI reviews, reconciliation and instrumentation QA are the jobs served by one skill for Google Analytics 4 (GA4) in the Claude marketplace. Working from aggregate data, it analyzes revenue, products, checkout and purchases as GA4 records them. Automations.app ships it in the plugin Google Analytics Skills – Automations.app, where it is listed as `ga4-ecommerce-reporting`.